Two per-minute budgets decide whether a Claude API request from an organization with a capacity commitment is prioritized: one for input tokens and one for output tokens. Picture a minute when ample committed input capacity remains but the output capacity is insufficient. The request then runs at standard tier, with best-effort availability. With enough room in both budgets, Anthropic assigns it to Priority Tier, the legacy tier that only existing commitment holders can use.